**Annotated listing: the smallest traced Claude call in Python**

The script below prints an OpenTelemetry span for one Anthropic Python SDK request. It needs two packages: `pip install --upgrade anthropic` and `pip install opentelemetry-sdk`.

```python
from anthropic import Anthropic
from opentelemetry import trace
from opentelemetry.sdk.trace import TracerProvider
from opentelemetry.sdk.trace.export import ConsoleSpanExporter, SimpleSpanProcessor

provider = TracerProvider()
provider.add_span_processor(SimpleSpanProcessor(ConsoleSpanExporter()))
trace.set_tracer_provider(provider)

client = Anthropic()

message = client.messages.create(
    model="claude-opus-5-6",
    max_tokens=1024,
    messages=[{"role": "user", "content": "Hello, Claude"}],
)
print(message.content)
```

*The imports.* Only `Anthropic` comes from the `anthropic` package. `trace` comes from `opentelemetry`, `TracerProvider` from `opentelemetry.sdk.trace`, and both `ConsoleSpanExporter` and `SimpleSpanProcessor` from `opentelemetry.sdk.trace.export`.

*The three provider lines.* A tracer provider is the OpenTelemetry object that creates spans and passes them on to an exporter. Here the exporter writes to the console, and `trace.set_tracer_provider(provider)` registers the provider. These lines sit above the request on purpose, because registration has to happen before the first call that should be traced.

*The client line.* `Anthropic()` receives no tracing arguments. The SDK uses whichever tracer provider the application registered, so the request looks like any untraced request. An application that wants the spans to reach a particular provider names it with the `tracer_provider` option. The equivalents are `tracerProvider` in TypeScript, Java and PHP, `option.WithTracerProvider()` in Go, `OpenTelemetry::tracer_provider()` in Rust, and `AddSource("com.anthropic.sdk.csharp*")` in C#.

*The output.* Besides the printed message content, the console shows a single span named `anthropic.messages.create`.